**I run a small shop and I'm looking at the Google Business Profile by Markifact plugin for Claude. I assumed that once it's connected, it answers reviews and edits my opening hours on its own without checking with me. Is that how it works?**

No. According to the plugin's listing in the Claude marketplace on claude.com, "Every change waits for your approval." The listing says that Markifact's Google Business Profile MCP, the tool behind the plugin, replies to reviews, publishes posts and photos, and updates hours and business details. Each of those actions is held until you approve it, so a review reply, a new photo or an edit to your shop's hours would wait for your approval first.